`client.leave()` has two behaviours in the Zoom Video SDK for Web, depending on its argument. Called with no argument, it takes the current user out of the session while the other participants stay. Called with `true`, it ends the session for all participants, an action that only the host can perform.

```javascript
// Leave session (others stay)
await client.leave();

// End session for ALL participants (host only)
await client.leave(true);
```